Who finds out when a workspace on Claude Platform on AWS hits its spend limit? The AWS Marketplace sign-up address does, along with the workspace's own recipients, or the organization's recipients when the workspace has none. A tier cap notice reaches the sign-up address and the organization's recipients, whereas an organization spend limit notice reaches only the organization's recipients. Recipients can't be chosen by role, so "all admins" is not an option. They are entered under **Email recipients** on the Claude Console's spend limits page.